**Q: What shortcuts does the Python sample program for async tools in Claude Managed Agents take? I'd like a list before code review.**

The tutorial program, which runs a custom `deploy` tool on a background thread while it messages the agent, makes three assumptions: exactly one `deploy` call, no budget, and no other call that waits on the client. Its deployment step is also fake. The stand-in `run_deploy` sleeps for 2 seconds and, given a branch, returns "Deployed to staging."

To bring it into an application, replace that stand-in with your own code and add handling for failures, such as an event stream that ends early. Reviewers should also know that it never checks a call's permission outcome, so it suits only tools on `always_allow`, the default for custom tools created through the API. Managed Agents is in beta (`managed-agents-2026-04-01`).